A developer building a receipt-scanning expense app on the Claude API logs every eval conversation to a trace file. Each test case includes a photo of a receipt, and the logger dumps the photo's base64 string straight into the trace text. The files are now huge, and anyone who opens one scrolls past screens of random characters before reaching the model's reply.

The eval hill-climbing workflow for Claude-powered apps, started with `/claude-api hillclimb`, improves an app round by round against a fixed eval, and it has a rule for this case: raw base64 and binary blobs stay out of the trace text. They bloat the file and render as noise. The developer changes the logger to write each image or binary payload to a sidecar file, meaning a separate file, and leaves a markdown reference to it in the trace.